Before her team tries a chat-based way of handling loans, Priya, a mortgage operations lead, has two practical questions. Could a junior officer end up doing more through a conversation than their account normally allows? And if a loan changes, will anyone be able to see afterward what was done? The Claude marketplace listing for nCino Mortgage LO MCP, a plugin for managing the nCino Mortgage pipeline from Claude, addresses both. It states that "Every action runs against your existing permissions and is written to the audit trail." By that account, the permissions that apply to an officer's request are the ones the officer already holds, and each action, such as reassigning a loan, leaves an audit record. The listing also describes the plugin as "permission-aware, and fully audited."